A marketing analyst set a cloud job to build a report once, early on launch day. An earlier job had died from a brief hiccup before it even began, so he planned to get up early and restart this one by hand if needed.

His job is a scheduled task in Claude Code on the web, and the Claude Code 2.1.345 notes (December 10, 2026) reported an improvement there. For one-time, Run now and API-triggered scheduled task runs, most that hit a temporary problem while starting are now retried instead of failing. The analyst's one-time run qualifies. The retry covers most such runs, not every one, and it concerns temporary problems while starting, so he should still check that the report was produced.